# Pairing session: getting a second model into a run

*Two engineers work in the Python SDK on a Claude Managed Agents (beta) agent. Its `multiagent_20261001` type and advisor are not available on Amazon Bedrock.*

**Noor:** Our lead runs `claude-opus-5-6`. I want the invoice extraction inside its workflow runs, the background programs it writes, done by `claude-haiku-5-5`.

**Ilya:** The agents a workflow defines for itself are inline agents, and they use the model of the agent the session runs. A different model requires creating an agent and listing it in `workflows.predefined_agents`.

```python
extractor = client.beta.agents.create(
    name="extractor",
    model="claude-haiku-5-5",
    tools=[{
        "type": "agent_toolset_20260401",
        "configs": [
            {"name": "web_search", "enabled": False},
            {"name": "web_fetch", "enabled": False},
        ],
    }],
)

lead = client.beta.agents.create(
    name="lead",
    model="claude-opus-5-6",
    tools=[{"type": "agent_toolset_20260401"}],
    multiagent={
        "type": "multiagent_20261001",
        "workflows": {
            "type": "enabled",
            "predefined_agents": [{"type": "agent", "id": extractor.id}],
        },
        "subagents": {
            "type": "enabled",
            "predefined_agents": [{"type": "self"}],
        },
        "advisor": {"type": "enabled", "model": "claude-opus-5-6"},
    },
)
```

**Noor:** What do the `configs` entries do?

**Ilya:** They switch off single tools in the toolset. Extraction never touches the web, so search and fetch are disabled.

**Noor:** And workflows, subagents and an advisor can share a block?

**Ilya:** Yes, all three sit side by side in `multiagent`. A run can draw on the listed extractor, inline agents, or both. Had we listed nobody, the workflow would define every agent.

**Noor:** Could the extractor have its own `multiagent` block?

**Ilya:** Then the lead couldn't list it, under `workflows` or `subagents`. The lead can list itself, though. That `self` entry reads back as its own `id` and `version`.